**The Claude iOS app announcement**

The Claude iOS app was announced as available through the Apple App Store in Anthropic's support article about the Consumer Terms of Service changes effective May 1, 2024. Anthropic described the app as putting the power of AI in the user's pocket. The same article explained that the updated terms clarified payment and management for subscriptions purchased via an app.